To improve performance, a fast and affordable model can have its plans or its work evaluated by a more intelligent model that it calls on. On the Claude Platform this pattern is named the advisor strategy. Anthropic marks it as beta and lists it next to batch processing, prompt caching and effort.